Moving through a large codebase without reading whole files is possible when code can be retrieved and edited one symbol at a time, for instance a single class, function or method. Semantic retrieval and editing tools of this kind are what the Serena plugin gives Claude. Its entry in the Claude plugin marketplace says the result is that Claude becomes a coding agent with IDE-like capabilities, that is, abilities resembling those of an integrated development environment.